When two prospects finish with equal scores, the one whose buying trigger is more recent goes higher on the list. An event from last week therefore places a company ahead of a tied company whose event dates from last quarter. This preference for recent signal, meaning fresh evidence of activity such as an expansion or a funding round, is how lead-finder, a skill in Anthropic's Small Business plugin, settles ties.